**Advanced match options** and **Subject pattern** are the two ways a Linked billing (beta) OAuth app specifies which tokens count as its back end's. The pattern is compared with a token's `sub` claim, while the advanced options hold claim conditions. `auth.claude.com`, Anthropic's authorization server, accepts any token from the selected identity provider that matches, so the settings should be as narrow as the back end permits.